**Environment inspection in practice**

Environment inspection, meaning that Claude observes the results of its actions, can take several practical forms in an agent built with the Claude API:

- Reading file contents before modifications
- Taking screenshots after UI interactions
- Checking API responses for expected data
- Validating generated content against requirements

Developers enable these checks by providing Claude with suitable tools and instructions.